**An admin renamed a group and our deny rule went quiet. What happened?**

*We have an Inference hooks server that checks `actor.groups` for "Contractors". It worked until someone changed the name to "External Staff".*

Your rule matched a name, and group names can change. In Inference hooks, a Claude Enterprise feature, each object in `actor.groups` gives a group's `name`. Once a group is renamed, a rule written for the old name stops applying to it. Names aren't unique either: two groups can have the same name, and a rule that matches that name applies to every group that carries it. When your AI security server's policy depends on names, plan for both renames and duplicates.